**Closing a UI-spoofing vector in the transcript**

A UI-spoofing vector tied to multi-line shell commands with a comment as their opening line was closed by changing what the transcript displays. Such commands now appear there in full. The fix applies to commands run through the Bash tool, and Anthropic released it in Claude Code 2.1.113.